Building a financial model, or refreshing an existing one, with real-time data while keeping a full audit trail is a task that Anthropic's finance offering handles. This is the financial modeling use case of Claude for Financial Services, the solution that connects Claude to the data sources financial professionals use daily. Investment advice is outside what the product is built for; its purpose is analysis and research.